"Email invitations outside your organization" is a setting in Organization settings > Artifacts on Claude Team and Enterprise plans. It must be on before users can invite outsiders to an artifact by email, a beta feature. The default is on for Team plans and off for Enterprise plans. An Enterprise Owner can instead turn on "Email invitations within your parent organization," which allows invitations only to colleagues in the company's other organizations. If the invite option is missing, ask an Owner or Primary Owner.